**Does saving money on the Claude API always mean worse answers?**

*I'm new to this and assumed every cost cut makes the output a bit dumber.*

It doesn't. Cost levers, the things you can change to reduce Claude API spend, fall into two kinds. The first kind, called free wins, lower what you pay and leave output quality where it was. Prompt caching is one example. The second kind, called tradeoffs, exchange cost for intelligence: you spend less by changing what the model can do. Model choice belongs to that group. Your assumption describes only the tradeoffs. Before making any cost change, work out which of the two kinds it is, because only one of them puts quality on the table.